**People keep saying "interleaved thinking." What does that actually mean on the Claude API?**

It means that Claude can think between tool calls. After a tool result comes back, Claude reasons about it before taking the next step.

Picture an inventory agent that checks stock and learns that an item is sold out. With interleaved thinking, Claude can consider that result and then decide what to do, such as looking up a substitute. How you get the behavior depends on the thinking mode. Adaptive thinking, which Claude Opus 5.6 always uses, interleaves automatically. Manual extended thinking (`type: enabled`) needs the `interleaved-thinking-2025-05-14` beta header, which works on Claude Sonnet 4.6 (deprecated there), Claude Opus 4.5, Claude Sonnet 4.5 and Claude Haiku 4.5.